**Incident review: the nightly agent that kept working (Claude Managed Agents, illustrative)**

*Setting.* A scheduled deployment on Claude Managed Agents (beta) started a session every night. One night the agent printed what looked like a third-party API key, and the on-call engineer tried to shut it down.

*What was tried, and why it fell short*

1. **Archived the agent.** Archiving an agent does not stop its running sessions.
2. **Paused the deployment.** This prevented further scheduled runs, though manual runs stayed possible. The live session continued, as it would have if the deployment had been archived, which ends the schedule permanently.
3. **Archived the vault credential.** Archiving or deleting a vault or credential pulls the secret from running sessions with no restart, but a delay is possible and the session itself carries on. A token that the agent had already obtained with the secret remained in the sandbox.
4. **Tried to delete the session.** A running session can be neither archived nor deleted.

*The order to use instead*

Send the `user.interrupt` event first, by itself. Pause the deployment next, or archive it if the schedule should never return. Rotate the possibly exposed key at the service that issued it. If workflow runs are open, send a `user.message` asking the agent to stop them, because interrupting ends none. Then wait until the session is `idle`.

*Disposing of the session*

The team wanted the transcript for this review, so archiving was the right final step: it preserves the history and blocks new events. Deletion is permanent and removes the record, the events and the sandbox, so it belongs at the point where the history is no longer needed.